**Downloads in the self-hosted Files API**

Downloading through the Files API (preview) on a self-hosted Claude Managed Agents server applies to files that an agent produced. An agent writes them under `/mnt/session/outputs` in its sandbox, and the server informs the agent of that directory. Files that a client uploaded are treated differently: the client may list them, read their metadata, and delete them, but downloading them isn't possible. On Kubernetes, sandbox copying must also be turned on before output files come out.